A Claude API response that arrives with no thinking, even though the request set `budget_tokens`, can be traced to how the request's last assistant turn begins. If a thinking block isn't at the start of that final assistant turn, the request is still served, but thinking is turned off. This is a turn structure rule of extended thinking, the deprecated fixed-budget thinking setting.